**`id` or `spend_limit_id` in the Claude API's spend limit deletion response?**

*My code logs `id` after it deletes a spend limit. I just noticed there's also `spend_limit_id` in the response. Are they different things?*

They always carry the same value, the ID of the deleted spend limit. The difference is status: in the response from the Claude API's beta Delete Spend Limit endpoint (`DELETE /v1/organizations/spend_limits/{spend_limit_id}`), `id` is deprecated and `spend_limit_id` is the field to use. The two appear side by side in the HTTP 200 body:

```json
{
  "id": "id",
  "spend_limit_id": "spend_limit_id",
  "type": "spend_limit_deleted"
}
```

Change your logging to read `spend_limit_id`. Because the values match, what gets logged stays the same.